A handover note for a moving company's quote assistant lists four unlabelled identifiers. Three begin with short prefixes and one is a long string with hyphens. The new developer has to match each one to a setting before the assistant can call the Claude API.

These values configure Workload Identity Federation, which exchanges an identity provider's JWT for a short-lived Anthropic token. The prefix of a tagged ID shows what it names:

- `fdrl_...` is a federation rule, set in `federation_rule_id` or `ANTHROPIC_FEDERATION_RULE_ID`.
- `svac_...` is a service account, set in `service_account_id` or `ANTHROPIC_SERVICE_ACCOUNT_ID`.
- `wrkspc_...` is a workspace, set in `workspace_id` or `ANTHROPIC_WORKSPACE_ID`.

The fourth value is different in kind, because an organization is identified by a UUID. It belongs in the `organization_id` request field or the `ANTHROPIC_ORGANIZATION_ID` variable, and the developer can check it against the Organization page in the Claude Console.